# Questions about letting Claude work on its own

These answers concern the unified Claude experience, in which chat and Claude Cowork share one conversation. It's available on Pro, Max, and Ultra plans and on Team and Enterprise plans where **Chat and Cowork unified** is turned on.

**Can Claude fill in a web form for me?**
Yes. Claude can open sites, read pages, click, and complete forms.

**Which browser does it use?**
There are two options: the browser built into Claude Desktop, or your own Chrome browser by way of Claude in Chrome. The built-in browser is within Claude's reach only while Claude Desktop is open.

**Can Claude repeat a job without my asking each time?**
Ask it to run the task on a schedule. With Slack connected, you might say "Every weekday at 8 AM, summarize new messages in my team's Slack channels," and Claude writes a new summary each weekday morning.

**Does my computer need to be on for that?**
Scheduled tasks can run in the cloud, so they carry on when the computer is off. A task that requires files or apps on your computer still needs Claude Desktop open.

**Where do I change a scheduled task?**
Visit claude.ai/scheduled-task, or choose **Scheduled** from the left sidebar or under **Explore**, on the web or in Claude Desktop. Open the task from there to edit it.

**Will Claude delete my files without asking?**
For folders you've connected in Claude Desktop, the default is that Claude asks before any permanent deletion. Two things are excluded from that protection. One is computer use, the feature through which Claude operates your apps by clicking, typing, and navigating the screen. The other is the files a task keeps for itself, whether in the cloud or on your computer.